**How rollup mode aggregates metrics**

Rollup mode is the date-range behavior that `starting_date` enables on List User Activity (`GET /v1/organizations/analytics/users`), a beta Claude API endpoint for Claude Enterprise organizations with a `read:analytics` key. Addable counters are summed across days. A distinct count is never summed where summing could double-count. Its range value is instead one of four things: recomputed exactly over the window, approximate with typical error under 2%, null, or, for creation-event counts, a per-day sum that is itself exact because per-day values cannot overlap. Each field's own description says which treatment applies.